To keep a local cache fresh, a developer at a fitness-club chain polls each company plugin in Claude and reloads its access rules whenever the plugin's last-modified time moves. An admin script then deleted the trainers' rule for a class-scheduling plugin, and the cache went on showing it.

The cache was watching the wrong signal. In the Plugins API, which only Claude Enterprise organizations can use, who can use an organization-owned plugin is held in installation settings. Removing one with `DELETE /v1/organizations/plugins/{plugin_id}/installation_settings/{target}` does not alter the plugin's `updated_at`. The change is recorded on the Activity Feed, part of the Compliance API.

The developer can look for the removal there, or read the current rules directly with `GET /v1/organizations/plugins/{plugin_id}/installation_settings`. That read takes an Enterprise Admin API key with the `read:plugins` scope, while the removal takes `write:plugins`.